**Memory Stores and How They Are Updated in the Claude API**

A `memory_store` in the Claude API is a named container that holds an agent's memories. Each store is scoped to a workspace. When a store is attached to a session through the session's `resources[]`, it is mounted as a directory that the agent can both read and write.

An existing store is edited through the beta Update a Memory Store endpoint, `POST /v1/memory_stores/{memory_store_id}`. Its JSON body accepts three parameters, `name`, `description` and `metadata`. All three are optional, so a request can carry only the one being changed.

The `name` parameter matters beyond labeling, because the store's name is used for its directory under `/mnt/memory/`. After a rename, sessions created from that point on use the new name for that directory. A team whose agent prompts mention the directory path should therefore treat a rename as a change to what new sessions see. The parameter is typed as an optional string or null, and a new name must be between 1 and 255 characters long and free of control characters.

A successful update returns a `BetaManagedAgentsMemoryStore` object. A sample 200 response, filled with placeholder values, looks like this:

```json
{
  "id": "id",
  "archived_at": "2019-12-27T18:11:19.117Z",
  "created_at": "2019-12-27T18:11:19.117Z",
  "description": "description",
  "metadata": {
    "foo": "string"
  },
  "name": "name",
  "type": "memory_store",
  "updated_at": "2019-12-27T18:11:19.117Z"
}
```

The three editable properties come back alongside `id`, the timestamps `archived_at`, `created_at` and `updated_at`, and a `type` whose value is `"memory_store"`.